When a check in a Claude Code plugin is performance-critical or has to be deterministic, a command hook, which runs a bash command, is the type to choose. Most other use cases are better served by prompt-based hooks, where an LLM makes a context-aware decision. That division of labor between the two hook types is the advice of the hook-development skill in Anthropic's plugin-dev toolkit.